**Decision guide: which agent field supplies which capability?**

An agent in Claude Managed Agents (beta) is a reusable, versioned definition of persona and capabilities, bundling a model, a system prompt, tools, MCP servers and skills. When a requirement arrives, the first question is which field it belongs in.

| Need | Field |
| --- | --- |
| Set the persona and standing behavior | `system` |
| Give the agent tools to call | `tools` |
| Connect standardized third-party capabilities | `mcp_servers` |
| Supply domain-specific context | `skills` |
| Pass work to other agents | `multiagent` |

**Persona or task?** Put behavior and persona in the system prompt under `system`. Descriptions of the work to do go in user messages, which are separate from the system prompt.

**Which tools?** The `tools` field can mix three kinds: pre-built agent tools, MCP tools and custom tools. For writing code, reading files or searching the web, the pre-built toolset already covers the need, among other abilities. Add it with this entry:

```json
{"type": "agent_toolset_20260401"}
```

**Third-party capability or domain knowledge?** MCP servers, listed in `mcp_servers`, provide standardized capabilities from third parties. Skills, listed in `skills`, provide context for a particular domain, and they do so with progressive disclosure.

**One agent or several?** Choose `multiagent` when the agent should hand work to other agents, either as subagents or in dynamic workflows. The same field optionally lets the agent consult an advisor model. One default matters here: under the `multiagent_20261001` type, dynamic workflows are enabled unless they are explicitly disabled.